**A colleague told me the Contentful MCP plugin has tools for working with AI actions, including looking at an invocation. Is she right, and what are they called?**

She is right. The tool list for the Contentful MCP plugin in the Claude marketplace includes `create_ai_action`, `delete_ai_action` and `get_ai_action`, which work on AI actions themselves. The one concerning invocations is `get_ai_action_invocation`. Their availability to an AI client is set by space admins in the Contentful Remote MCP App, which must be installed in a Contentful environment before the Remote MCP server can be used in it.